People using your product should know the relevant risks and agree before Claude starts operating a desktop for them. One such risk is prompt injection, where instructions on webpages or in images might override yours. Disclosure and consent both need to happen ahead of activation, not afterward. This expectation applies to any developer who turns on Claude's computer use tool in their own products.